**Q: We keep our Claude skill in Terraform, but a teammate got impatient and published a fix to it directly, without touching our config. What happens to that fix the next time I apply?**

The next apply publishes the files from your Terraform configuration again. That is how the `anthropic_skill` resource in the Anthropic Terraform provider handles a version published outside Terraform.

A new version contains only the files declared in the resource's `file` blocks, so the version your apply publishes reflects the configuration, not your teammate's change. To carry the fix forward, put it in the configuration before applying, either in a `file` block's `content` text or in the file on disk that its `source` argument points to.